A publisher generates very long study guides overnight through batch requests. To fit a whole guide in one response on Claude Opus 5.5, the job sends the `output-300k-2026-03-24` beta header and a large `max_tokens`. After a move to Claude Opus 5.6, those requests return errors even though the header is still attached.

Extended batch output isn't available on the newer model. The header raises the output limit for batch requests on Claude Opus 5.5, but it has no effect on Claude Opus 5.6. A request whose `max_tokens` is over the standard limit therefore returns an error.

The job has to keep batch output within the standard limit by lowering that value. The field is spelled differently across SDK languages: Java and PHP code uses `maxTokens`, while C# and Go code uses `MaxTokens`. A search of the publisher's codebase should cover whichever spelling applies.